**Giving one group admin and engineering groups developer access**

Suppose members of `cma-admins` should administer a self-hosted Claude Managed Agents server while groups matching `eng-*` get developer access, with tokens carrying the audience `api://cma-server`. The YAML settings file expresses that as follows:

```yaml
auth:
  issuers:
    - name: okta
      issuer_url: https://login.example.com/oauth2/default
      audiences: [api://cma-server]
      roles:
        - group: cma-admins
          role: admin
        - group: "eng-*"
          role: developer
```

This block is an issuer entry under `auth.issuers`. Avoid such group mappings if your provider, like Google or GitHub Actions, signs every customer's tokens under a single issuer URL.